`counter-submission.md` is the post-submission record that the `/ip-legal:takedown` skill, in the ip-legal plugin of Anthropic's claude-for-legal repository, tells Claude to write after a DMCA counter-notice has been submitted. Its path is:

```
<matter-folder>/takedown/<slug>/counter-submission.md
```

The record captures the service provider, the date submitted, the confirmation ID and the calendared end date of the 10–14 business-day watch window. It also sets a watch for a suit filing in the claimant's district, and it holds a plan if the content is restored and a plan if suit is filed.